With three environments on Kubernetes, ending the no-deletion period after a rollback of self-hosted Claude Managed Agents takes three runs of the sandbox chart's `helm upgrade`, each from the archive of the release that is running. First copy the `/workspace` files that you need, because sessions already idle past the limit can lose them within minutes. The value that those runs apply is `dispatcher.retentionDays`, the idle cleanup limit, which you return to its recorded value in the running release's sandbox values files.